The MCP client in the Claude Academy chatbot project, from the course "Claude with Google Cloud's Vertex AI", lives inside the application's own server. It is the component that handles user interactions and communicates with Claude. From that position it talks in both directions with the MCP server, which is a separate component whose tools read and update the project's documents. The application's server and the MCP server are therefore two different things, even though both are called servers.